Before her Claude Code plugin reaches its first stable release, Annika wants a few colleagues in QA to try early builds. She needs the release number to show that a build is not final.

Pre-release versions cover this. They go in the `version` field of `plugin.json`, the plugin's manifest, as a semantic version (MAJOR.MINOR.PATCH) followed by a hyphen and a label. The plugin-dev manifest reference shows three forms: `"1.0.0-alpha.1"` for an alpha release, `"1.0.0-beta.2"` for a beta release, and `"1.0.0-rc.1"` for a release candidate. For her earliest build, Annika writes:

```json
{
  "version": "1.0.0-alpha.1"
}
```

She moves to the `beta` form and then the `rc` form as testing goes on. When the plugin is finished she sets `"1.0.0"`, which the same reference describes as the first stable release.